Prefill, the practice of providing the first part of Claude's response in a request, became compatible with tools on January 15, 2025. From that date the Claude API allowed a developer to prefill the response while using tools. The change was released on the same day as an update that made prompt caching easier to use.